**Just ran `docker compose up -d --force-recreate cma-server` for our self-hosted Claude Managed Agents stack. How do I know it came back up, and where do I look if it didn't?**

Ask Compose for the service's status:

```bash
docker compose ps cma-server
```

You want it to show `healthy`. Anything else means it's time to read the logs, for both the `migrate` and `cma-server` services:

```bash
docker compose logs migrate cma-server
```

If you had just edited email settings, a few mistakes are known to stop the server from starting: two `console` sections in the settings file, `mail.port` set to `465`, or `mail` settings present without all of `host`, `from` and `recipients`.